**Code review: Python constants for a Claude Mythos 5.1 integration**

The pull request adds these application-level constants, with prices in dollars per million tokens.

```python
MODEL_IDS = {
    "claude_api": "claude-mythos-5-1",
    "foundry": "claude-mythos-5-1",
    "bedrock": "claude-mythos-5-1",
    "bedrock_runtime": "claude-mythos-5-1",
}
INPUT_PRICE = 10.00
CACHE_READ_PRICE = INPUT_PRICE * 0.10
```

**Model IDs.** The Claude API and Microsoft Foundry entries are right. The same `claude-mythos-5-1` string would also serve both Claude Models on Google Cloud offerings, Google managed and Anthropic managed. Both Bedrock entries are wrong. Amazon Bedrock uses `anthropic.claude-mythos-5-1`, and Amazon Bedrock (bedrock-runtime) uses `global.anthropic.claude-mythos-5-1`.

**Cache read price.** A cache read reuses prompt content stored by prompt caching, and its rate depends on the model. The 10% multiplier yields $1.00, four times the real price of $0.25. Claude Mythos 5.1 is billed at 2.5% of base input, as are Claude Mythos 5.2, Claude Fable 5.1 and Claude Fable 5.2. The rate is 5% for Claude Opus 5.6, Claude Opus 5.5, Claude Sonnet 5.6 and Claude Sonnet 5.5, while 10% applies to the remaining models. Store the rate per model.

**Missing write prices.** Cache writes on Claude Mythos 5.1 are priced by duration: $12.50 for the 5-minute write and $20 for the 1-hour write.

Suggested revision:

```python
MODEL_IDS = {
    "claude_api": "claude-mythos-5-1",
    "foundry": "claude-mythos-5-1",
    "bedrock": "anthropic.claude-mythos-5-1",
    "bedrock_runtime": "global.anthropic.claude-mythos-5-1",
}
INPUT_PRICE = 10.00
CACHE_READ_PRICE = 0.25
CACHE_WRITE_5M_PRICE = 12.50
CACHE_WRITE_1H_PRICE = 20.00
```